**We're designing a multi-model system. Is Claude Fable 5.2 a sensible choice for the top of it, and what should we watch on cost?**

Early testers got good results using Claude Fable 5.2 as the planner and orchestrator that directs other models. Delegating to subagents, the agents it starts to handle pieces of a task, can finish the job sooner when the work runs well in parallel.

The cost to watch is the subagents themselves, since they can make up a large part of what a session costs. Check which model your subagents use by default before you estimate spending for a system that has Claude Fable 5.2 in the orchestrator role.